# How to set up a Claude API agent that fixes failing tests in an unfamiliar repository

Suppose outside contributors submit code and you want Claude to repair the failing tests. The Anthropic-provided tools on Claude Platform are built to be used together, and a common pattern joins two tools that handle complementary stages of a job. For software work, those two are the text editor tool and the bash tool.

**1. Declare both tools.** This JSON shows only the `tools` array of the request:

```json
{
  "tools": [
    { "type": "text_editor_20250728", "name": "str_replace_based_edit_tool" },
    { "type": "bash_20250124", "name": "bash" }
  ]
}
```

**2. Know which tool does what.** Reading and changing files belongs to the text editor. Running tests and build commands belongs to bash. Together they form the canonical development loop: look at the code, edit it, run the tests, and go around again.

**3. Run the calls yourself.** Both tools are client-executed, which means your application carries out each call. Your application therefore decides which files and which commands the agent can reach. The code execution tool works differently: it runs server-side and leaves no client-side sandbox for you to manage.

**4. Limit access.** Contributed code is untrusted code. Give the agent a constrained working directory, and add a command allowlist, which is a list of the commands your application agrees to run.

**5. Adjust the set as needed.** The editor and bash pairing is a starting point and not a prescription, so you can mix in other Anthropic-provided tools when the task calls for them.